**New to generating UIs with the Claude API. I really dislike purple gradients and Inter everywhere. What should I tell Claude Opus 4.8?**

Put this short block in your prompt:

```text
<frontend_aesthetics>
NEVER use generic AI-generated aesthetics like overused font families (Inter, Roboto, Arial, system fonts), cliched color schemes (particularly purple gradients on white or dark backgrounds), predictable layouts and component patterns, and cookie-cutter design that lacks context-specific character. Use unique fonts, cohesive colors and themes, and animations for effects and micro-interactions.
</frontend_aesthetics>
```

It rules out both of your complaints and names what to do instead. On Claude Opus 4.8 it works well alongside the two techniques for design variety: giving a concrete design spec, or having the model propose options before it builds.